**I've reviewed plenty of integrations and like to see the tool names first. Which ones does the Epiq Access plugin for Claude list?**

The Epiq Access page on the Claude marketplace names five under its "Tools" heading:

- `get_my_applications`
- `get_my_projects`
- `get_my_support_tickets`
- `get_my_workspaces`
- `get_support_ticket_details`

Four of the names start with `get_my_` and end in applications, projects, support tickets and workspaces. The fifth, `get_support_ticket_details`, is the second one whose name refers to support tickets. Users of the plugin ask natural language questions, and the listing's examples include "What apps do I have access to?" and "Do I have any open tickets?"